**Server tools in the Claude API**

Server tools execute on Anthropic's infrastructure, and your application contains no handler code for them. The group consists of web search, web fetch, code execution, advisor, tool search, and the MCP connector. You see results directly, unless Claude calls the tool in the same group of parallel tool calls as one of your client tools. This Python SDK request uses web search:

```python
response = client.messages.create(
    model="claude-opus-5-6",
    max_tokens=4096,
    tools=[{"type": "web_search_20260209", "name": "web_search"}],
    messages=[{"role": "user", "content": "What is the latest on the Mars rover?"}],
)
```